`cma-server` is the server component of self-hosted Claude Managed Agents. It serves the Managed Agents API, runs the agent loop, and stores agents, sessions and the history of each session. Whenever the agent needs the model, `cma-server` calls your inference provider. One job is outside its role: it never runs an agent's shell or file tools, which workers execute in your sandboxes.